# Questions and answers: hooks in place of `canUseTool` in the TypeScript Claude Agent SDK

In the Claude Agent SDK, `canUseTool` is the callback that decides tool calls that still need approval. Certain options keep calls from reaching it, and hooks then become the place to make a decision.

**My app sets `permissionMode: 'bypassPermissions'` and prints a warning. Where should my checks go?**

A `CLAUDE_SDK_CAN_USE_TOOL_SHADOWED` warning that starts with `canUseTool will not be invoked: permissionMode 'bypassPermissions'` points to that option as the cause. Move the callback's checks into a `PreToolUse` hook, which runs for the approved calls too.

**Which hook can decide a call when I set `permissionPrompts: 'none'`?**

A `PermissionRequest` hook can. With this TypeScript option, Claude Code doesn't call `canUseTool` at the final permission step. The `PermissionRequest` hook gets its chance, and a call that it leaves undecided is denied. Claude Code v2.1.259 or later is required.

**Can a `PreToolUse` hook approve any command it chooses?**

No. When an `rm` or `rmdir` command targets something that Claude Code recognizes as a critical path, an `allow` from a `PreToolUse` hook can't approve it. This command is an example:

```bash
rm -rf ~
```

**Is a hook's `allow` as strong as its denial?**

It is weaker. Hooks run first in permission evaluation and can deny a call outright. After an `allow`, Claude Code still evaluates deny rules and ask rules, so a matching deny rule blocks the call and an applicable ask rule sends it on for confirmation.